**`zoomCampaignSdk:ready`**

`zoomCampaignSdk:ready` is the event that gates native bridge registration in Zoom's Virtual Agent samples for Android and iOS. The native bridge is the link between the JavaScript side and the app's native code, and the samples register it only after this event has occurred.

```
zoomCampaignSdk:ready
```

The Samples Validation reference in the virtual-agent skill of the Zoom plugin, a partner-built Claude plugin in anthropics/knowledge-work-plugins, lists this gating as a pattern confirmed in both sample repositories.